**Why batch prompts and replies appear in your traces**

Prompts and replies from batched Claude API requests can show up in tracing data when Full content is in use. The cause, described on December 10, 2026, is that the API produces spans for a Message Batch's requests at the time it processes them, so a big batch can produce a high span volume. To exclude one batch, clear the sampled flag in the `traceparent` header that you send when creating it. The spans in question are named `anthropic.messages.create`.